Tracing a Safety Case or an Access Transparency record back to one customer is easier when a platform has kept a log of its traffic. On Claude Platform, a provider of Enterprise Frontier Safeguards (EFS) builds that log by pairing two values: the customer's user profile ID and the response's message ID, which has the form `msg_...`. An entry is written for each response that has a message ID.